The owner of an online pottery shop already runs automations on Zapier and wonders whether other small businesses are adding Claude to their workflows or whether she would be an outlier. Anthropic's case study on Zapier and Claude Enterprise reported that the Anthropic integration on Zapier was processing 10 times more tasks than the year before. The growth came from Zapier's users building workflows that use Claude's capabilities for their own businesses. The case study links this to Zapier's internal AI-first philosophy, saying that approach had translated into increasingly valuable tools for Zapier's customers. The 10x figure compares the year of the case study with the previous year.